For production-readiness patterns in computer- and browser-use agents built on Claude, the README of Anthropic's browser automation demo recommends the Computer Use Best Practices quickstart. It is a full GUI agent that runs natively on macOS, uses screenshot-and-click interaction plus a Playwright browser tool, and accompanies Anthropic's computer-use best-practices guide. The recommendation comes from `browser-use-demo` in `claude-quickstarts`, which is kept deliberately minimal: it is a containerized reference that runs in Docker and concentrates on browser-only automation through the DOM.